# The Write tool in the Python Agent SDK

`Write` is the tool that Claude calls to put content into a file when it runs through the Python Agent SDK (`claude-agent-sdk`). Its input has two keys, both strings: `file_path`, the absolute path of the target file, and `content`, the text to store there.

```python
{
    "file_path": "/home/dev/app/settings.py",
    "content": "DEBUG = False\n",
}
```

The output begins with `type`. A value of `"create"` means that the call made a new file, and `"update"` means that it overwrote an existing one. `filePath` and `content` report what was written and where. The optional bool `userModified` records whether the user edited the proposed content before accepting it.

Three further keys describe the change itself.

`structuredPatch` is a list of diff hunks, where a hunk is one block of the diff. Each hunk carries the integers `oldStart`, `oldLines`, `newStart` and `newLines`, plus `lines`, a list of strings. The list is empty in three situations: the file is new, nothing changed, or Claude Code skipped the diff.

`originalFile` holds the previous content. It is `None` for a new file, and also when the previous content was too large to include.

`gitDiff` is an optional git summary for the file. It contains `filename`, a `status` of `"modified"` or `"added"`, the integers `additions`, `deletions` and `changes`, the `patch` string, and `repository`, which is the GitHub owner/repo when available and `None` otherwise.

Because an empty `structuredPatch` and a missing `originalFile` each have more than one cause, `type` is the key that tells a new file from an overwritten one.